Two support tickets with the same intent might still be routed or prioritized differently. One could be more urgent, come from a different type of customer, fall under another SLA (service level agreement) or be written in another language. Factors such as these are the other routing criteria that a developer should weigh alongside intent when building automated ticket routing with Claude.